# How to plan a new Claude Enterprise MCP tunnel install with your own certificates

Using your own certificates for an MCP tunnel in Claude Enterprise means you create the certificate authority (CA) and, if you choose, the server certificate for the proxy in the tunnel stack, the software you deploy. This approach is available wherever MCP tunnels are, with the same availability.

1. **Pick a deployment method.** One setup path covers Helm, Argo CD, `kubectl apply` and Kustomize. The other uses Docker Compose on a Linux host. For a new install, follow the chosen setup procedure from its start.

2. **Decide what the setup component keeps.** The stack's setup component can do part of the certificate work, and the three certificate options differ in how much. A setup token leaves it the most. Your own CA leaves it issuing and renewing the server certificate. Your own server certificate moves that job to you, and it is the required option for `kubectl apply` or Kustomize.

3. **Create the CA.** Both of the "your own" options begin with a CA that you make.

4. **Ask an Owner to add the CA.** A person with the Owner or Primary Owner role does this in claude.ai.

5. **Plan credentials and network access.** The stack needs a connect token. It has no need for a setup token or for access to `api.anthropic.com`, since the Owner adds the CA.

6. **Schedule the upkeep.** Replacing the CA in time for its expiry deadline is your responsibility under every option. If you issue the server certificate, schedule its checks and renewals as well.